**Four misreadings of Claude structured outputs, corrected**

Structured outputs make Claude's response follow a JSON schema that travels with the request. The statements below each get a detail of the feature's retention terms or availability wrong.

**"Nothing from the request is kept."** The feature's Zero Data Retention (ZDR) eligibility is qualified. Neither the prompt nor Claude's output is stored, but the JSON schema is cached. Restrictions also apply to Covered Models.

**"The schema cache ends 24 hours after the first request."** The limit is up to 24 hours since the schema was last used. A schema sent on Monday and again on Tuesday has its window measured from Tuesday's request.

**"Tools marked strict follow different retention rules."** Strict tool use, enabled with `strict: true` on a tool, relies on the same grammar pipeline as structured outputs and falls under the same terms. Only the JSON schema is cached, for as long as 24 hours after its latest use. Prompts and outputs stay unstored, and the restrictions for Covered Models carry over.

**"It is stable only on Anthropic's own API."** The Claude API is one of seven platforms on which structured outputs have stable status. On the AWS side, the status is stable for Claude Platform on AWS, Amazon Bedrock and Amazon Bedrock (bedrock-runtime). For Claude Models on Google Cloud, it is stable in the Anthropic managed offering and in the Google managed offering. Microsoft Foundry lists it as stable too.